To create a simple Claude Code slash command, a developer writes a Markdown file in `.claude/commands/` and then calls it by the file's name. A file saved as `.claude/commands/git-status.md` becomes `/git-status`, and one saved as `.claude/commands/review.md` becomes `/review`. Worked examples of this pattern for everyday tasks are gathered in `simple-commands.md`, under the heading "Simple Command Examples". That file belongs to the command-development skill of the plugin-dev plugin in the anthropics/claude-plugins-official repository on GitHub.